**Q: I want to warn a staff member before I sign them out of Claude Enterprise by API. What should I tell them to expect on their devices?**

Tell them two things. First, all of their sign-in sessions end, in every browser and on every device. Second, their trusted devices are dropped. A trusted device is a browser, computer, or phone that they registered as trusted for sensitive actions, and they'll need to register each one again.

Mention that this isn't confined to your organization. Sessions and trusted devices are tied to the person's account, so the beta Admin API call `POST /v1/organizations/users/{user_id}/sign_out` also affects other organizations that they belong to and any individual plan. They can sign in again right away.